**Repeating a refined weekly plan in any chat**

After some rounds of adjustment, a user's weekly-planning workflow in Claude settles: certain sources get searched, certain information is included, the styling is decided, and the output is saved in a particular format. Those choices can be preserved so that Claude carries out the task automatically in whichever chat the user opens. The feature for this is a Skill, which teaches Claude to do a task the way the user does it.